**Briefing: getting material into and out of Claude when using Opus 5.5**

*Connectors.* Anthropic's article "Using Claude Opus 5.5 as your daily driver for knowledge work" (November 12, 2026) calls connecting Claude to work files and systems one of the most useful steps for getting output that fits a person's work. Connectors are the means by which Claude reaches those files and systems. With them, Claude can go get what a task needs and is not limited to what the user pastes in. On Team and Enterprise plans, members cannot use a connector until an owner has turned it on.

*Charts and images.* Anthropic recommends sharing the chart, screenshot, or diagram itself with Opus 5.5 and not copying its numbers into the prompt. Workarounds built for earlier models, such as transcribing a chart's values, may no longer be needed.

*Style references.* A team has two ways to give Opus 5.5 its house style. It can paste brand or writing guidelines into the request, or it can point Claude to its best existing decks and ask it to match them. A Google Drive folder that Claude can reach through a connector is one place to keep such decks. Anthropic says to expect a few rounds before the result is exactly right.

*Exports.* Finished work can go to colleagues who do not use Claude. A deck can be exported to PowerPoint, PDF, or Google Slides, and a doc can be exported to Word, PDF, or Google Docs.